The marketing plugin from anthropics/knowledge-work-plugins, Anthropic's GitHub repository of role-specific Claude plugins, drafts content, plans campaigns, enforces brand voice, briefs on competitors and reports on performance across channels. Nine connectors link it to external tools: Slack, Canva, Figma, HubSpot, Amplitude, Notion, Ahrefs, SimilarWeb and Klaviyo.